Files, Message Batches and Skills on Claude Platform belong to a single workspace, but the workspaces themselves don't, and neither do the people in the organization. Those two are handled at the organization level. So a provisioning job that opens a workspace for a new project, assigns its members, prints the current list or archives an old one is making organization-level calls. The interface for that work is the Admin API, and its workspace endpoints are usable only with Admin API credentials.